With several Claude Code sessions going at once, Gareth, a bioinformatics analyst, loses track of which is which. Looking at one of them, he can't tell whether it is an ordinary session or one of the jobs he sent to the background.

Typing `/status` answers this. Claude Code 2.1.221 changed `/status` to show the session kind. An ordinary session is shown as `interactive`. A background job is shown with one of two labels, `attached` or `unattended`. So Gareth may see any of three values: `interactive` tells him it is not a background job, while `attached` and `unattended` both mean it is one and tell him which state it is in.